**Does "Claude for the legal industry" cover rollout, or only products?**

It covers both, along with customer examples. According to its foreword, Anthropic's guide "Claude for the legal industry" does three things: it walks through each Claude product, it offers customer examples from across the legal industry, and it shares tips on how to roll out Claude inside an organization. The products that the foreword names are Claude for chat and research, Claude Cowork for matter-level work across files and apps, and Claude for Microsoft 365 for Word, Excel, PowerPoint and Outlook.